A Claude skill's main file has to be called exactly SKILL.md, and the name is case-sensitive. Running `ls -la` in the skill's folder should show SKILL.md, which is the check Anthropic recommends after renaming the file. When the name is anything else, the skill won't upload, and "The Complete Guide to Building Skills for Claude" identifies the resulting message as "Could not find SKILL.md in uploaded folder".